**Q: I do mostly VAT, CT and ledger reviews. What are the actual tool names in the Dext connector that Claude would have for that work?**

The Dext connector's Claude marketplace listing includes ten tax and ledger tools:

- `get_ct_estimate`
- `get_vat_return`
- `get_xero_bank_balances`
- `invoice_lookup`
- `list_invoices`
- `list_aged_payables`
- `list_aged_receivables`
- `list_assets`
- `list_journals`
- `list_wages_journals`

CT stands for Corporation Tax, which the connector estimates for an accounting period. Live bank balances are available for clients connected to Xero. The listing states that every tool is read-only, so none of them posts journals or files returns.